Solvers testing a crossword constructor enjoy reading Claude Opus 5.6 explain its theme live. They would also like to see the clue list forming while Claude fills in the arguments of the tool that saves the puzzle.

One loop over the Python SDK's `client.messages.stream(...)` helper shows both. Prose arrives in `"text"` events and tool-input fragments arrive in `"input_json"` events, immediately when the tool sets `eager_input_streaming`:

```python
for event in stream:
    if event.type == "text":
        print(event.text, end="", flush=True)
    elif event.type == "input_json":
        print(event.partial_json, end="", flush=True)
response = stream.get_final_message()
```

Treat `event.partial_json` as material for the screen. When it is time to save the puzzle, take the `tool_use` blocks from `response.content` and read `block.input`. That assembled object is what the app validates and then passes to the tool.